Before asking for a weekly growth update, the operator of a small print shop wants to know what will land in front of her and how long it will be.

The marketing-monday skill, part of Anthropic's Small Business plugin, produces one page in five parts:

1. **Headline**: the one thing that matters this week, in a sentence.
2. **How growth performed**: the numbers, each with its comparison.
3. **What customers said**: themes with verbatim quotes.
4. **What changed around you**: competitor moves, observed and dated.
5. **Do these three things this week**: exactly three actions, ranked by size of impact.

The page is written by reading the growth, review and competitor inputs together. It does not hand over three separate write-ups intact, and the actions come last.